**IT just swapped my old Claude add-in storage back in on my Windows PC after the Office update. Is it fixed for good now?**

Don't count on it lasting, because Office can change the folder again after a later update. When you open the Office app and the Claude pane, your earlier Claude for M365 skills and chats appear again. In a third-party platform deployment, some chats can stay unlisted.

Act on it right away. Download the transcripts you need with **⋮ > Download Transcript**. Where the **Skills** menu offers **Save to claude.ai**, save each uploaded skill there: hover over the skill and click the cloud icon. That icon appears only when the add-in connects to claude.ai with a Claude account.